# Four misconceptions about eval reports in the claude-api skill

The skill's build-eval workflow has two report builders: a full viewer (`build-report.mjs`, usually absent because it is not extracted with the skill) and a lite report (`build-report-lite.mjs`, always extracted). Both produce `report.html`.

**"The user can just read `results.jsonl`."** Raw JSON is never the deliverable; the user is shown `report.html`. On a machine with neither `node` nor `bun`, a markdown table computed from `results.jsonl` takes its place. It lists case, split and the per-variant mean of the primary metric over status-ok reps, which are the numbers that `trajectory/scores.tsv` would hold, and it comes with the trace file paths. Hand-written HTML is not a substitute even then.

**"The runner has to render the PDFs and plots."** For input PDFs or images, computer-use screenshots, generated HTML, SVG or plots, and files that the model wrote, the runner only fills the attachment slot. Rendering is prebuilt in the full viewer. The lite report renders none of these; it links the trace file, and the user opens the referenced paths directly.

**"Storing an output twice is safer."** The full viewer gives fenced `html`, `svg` and `json` blocks in an assistant turn's `content` a "> Render" toggle automatically, but drops that toggle on any turn that already has attachments. An output belongs in `Turn.attachments` once, as the single source, with no extra screenshot file and no dependence on a fenced block.

**"An adapter or a dashboard can replace the standard report."** Writing a custom adapter is a full-viewer feature, and for results in another shape `shared/evals/report/SCHEMA.md` is the field reference. A requested chart, on-page diff or dashboard is built as an extra page beside the deliverable, following that file's "Pages beyond `report.html`" rules, and never in place of it.